**Briefing: Datadog Agent Observability on the Claude Marketplace**

*What it is.* Datadog Agent Observability is an AI observability product. The Claude Marketplace lists it under "AI Observability" with the label "Powered by Claude". Datadog's one-line pitch for the product reads: "Ship and run production-grade AI agents with confidence across your entire app stack."

*Who makes it.* The listing describes Datadog as an autonomous observability and security platform. Its users are engineering and security teams, and they monitor four kinds of things with it in one place: applications, infrastructure, agents and models. Observability here means watching how a running system behaves through its telemetry, the data it emits, such as metrics, traces and logs.

*How it connects to Claude.* Datadog offers two integrations out of the box, one for Anthropic and one for the Claude Agent SDK. They capture traces and performance telemetry automatically. A trace is a record of the steps a system took while doing a piece of work. According to the listing, this automatic capture makes Claude-powered agents easier to monitor and optimize.

*How it is bought.* Datadog Agent Observability is available through the Claude Marketplace. An organization that already has an Anthropic commitment can apply that commitment to the product. The listing invites buyers to contact the team to find the right path for their organization.